**Q: I'm new to equity research and looking at the earnings-analysis skill in Anthropic's financial-services repo. What kinds of charts does it want in an earnings update?**

Charts come in Phase 3 of the skill's workflow, Chart Generation, which is allotted 1-2 hours. The skill, part of the earnings-reviewer agent plugin, calls for 8-12 charts focused on quarterly trends and on what's new. It lists these subjects:

- Quarterly revenue progression
- Quarterly EPS (earnings per share) progression
- Quarterly margin trends
- Revenue by segment/geography
- Key operating metrics
- Beat/miss summary
- Estimate revisions
- Valuation charts

Chart specifications are kept in `references/workflow.md`.